A podcast hosting company summarizes episode transcripts in bulk with Claude. Its Go worker has been appending each job's ID to a text file, and a redeploy just wiped that file. The developer wants to ask the platform which jobs exist.

Those jobs are Message Batches, groups of Messages API requests that Claude processes asynchronously, and the Message Batches API can list them. The Claude Go SDK offers `client.Messages.Batches.ListAutoPaging`, which returns an auto-paging iterator, so the worker needs no paging code of its own.

```go
iter := client.Messages.Batches.ListAutoPaging(ctx, anthropic.MessageBatchListParams{Limit: anthropic.Int(20)})
for iter.Next() {
    fmt.Println(iter.Current().ID)
}
if err := iter.Err(); err != nil {
    log.Fatal(err)
}
```

`iter.Next()` advances to the next batch, `iter.Current()` returns it, and its `ID` field is the value the lost file used to hold.